Chen's agency built a hotel site quickly with ready-made style classes. Now the designer points out that the room listings look squeezed a little above the width where the layout switches, and she asks whether the switch can be moved for that one page.

Anthropic's article "Build responsive web layouts" (October 10, 2025) sets out this trade-off for CSS frameworks such as Bootstrap and Tailwind. Their responsive utilities speed up development through consistent breakpoint conventions and pre-tested responsive patterns. They also lock developers into predefined breakpoints, the widths where styles change, which may not align with specific design needs. In the article's example, a framework's tablet breakpoint might trigger at 768px when the content actually needs adjustment at 850px. Customizing these breakpoints usually requires project-wide configuration changes that affect every responsive utility across the codebase, so Chen's change would probably reach well beyond one page.